Imagine an MCP server behind a Claude Enterprise MCP tunnel whose `401` response names no scopes. Under dynamic client registration, Claude falls back to `scopes_supported` in the protected-resource document and registers those; had the `401` named scopes, Claude would register them instead. Everything Claude requests at sign-in must come from the registered set, or the connector needs your own OAuth client. The space-separated request list, for example `openid docs:read docs:write offline_access`, goes in **Requested scopes** under the connector's **Tunnel OAuth configuration** setting. It should contain `offline_access` if the authorization server's metadata lists that scope, so members stay connected.